Whitespace handling in SEP-2243, the Model Context Protocol (MCP) proposal on HTTP headers for the Streamable HTTP transport (created 2026-02-04, Final), protects the edges of a tool argument that is mirrored into an `Mcp-Param-{Name}` header. Clients MUST use Base64 encoding when the value starts or ends with a space (0x20) or a horizontal tab (0x09). The rule exists because HTTP parsers typically trim leading and trailing whitespace from header values. The SEP records the accepted design and omits later protocol changes. The value `" padded "` is sent as follows:

```text
Mcp-Param-Text: =?base64?IHBhZGRlZCA=?=
```